To keep a kiosk app for a science center lean, a developer stores only two things per visitor chat: the visitor's questions and the most recent response identifier. Claude's answers are displayed and discarded, and handling a lost conversation is filed under "later."

With message threads, a beta Messages API feature (header `message-threads-2026-08-12` on every request), the application remains the source of truth. A thread is best-effort, and no response says whether the API stored that turn. The kiosk may find out only when a continue request returns a 404 with `thread_not_found`, and no API reads a thread back.

Recovery means a new create request with the full conversation, which the kiosk can't assemble without Claude's replies. So it should keep every message, replies included, and build that replay path from the start. The saved replies are for replay and don't go into continue requests.